# Discovery in the Model Context Protocol

The Model Context Protocol (MCP), in specification version 2026-07-28, defines a method called `server/discover`. A client sends it to ask a server to advertise three things: the protocol versions it supports, its capabilities, and other metadata about itself.

The obligation is asymmetric. Every server on this protocol version MUST implement `server/discover`. A client MAY call it but does not have to, because the two sides can also negotiate a version inline through the `_meta` field carried on each request.

The message that starts discovery is a `DiscoverRequest`. It is a JSON-RPC request, meaning a message that expects a response, with four members: `jsonrpc` set to `"2.0"`, an `id`, `method` set to `"server/discover"`, and `params` of type `RequestParams`.

```json
{
  "jsonrpc": "2.0",
  "id": "discover-1",
  "method": "server/discover",
  "params": {
    "_meta": {
      "io.modelcontextprotocol/protocolVersion": "2026-07-28",
      "io.modelcontextprotocol/clientInfo": {
        "name": "ExampleClient",
        "version": "1.0.0"
      },
      "io.modelcontextprotocol/clientCapabilities": {}
    }
  }
}
```

In this request, `params` holds only `_meta`, where the client states its protocol version, its name and version, and an empty set of client capabilities.

When discovery succeeds, the server answers with a `DiscoverResultResponse`. That envelope consists of `jsonrpc: "2.0"`, an `id`, and a `result` whose type is `DiscoverResult`. One field of the result, `supportedVersions`, is an array of strings naming the MCP protocol versions the server supports. The client should pick one entry from that array and use it for the requests that follow.